**If I base my Claude Code agent on plugin-dev's validation template, it's supposed to run when the user just says they're ready to commit, even without asking for a check. Have I got that right?**

That's right. In the plugin-dev agent triggering guide, the validation agent template is for validating code before commit or merge, and its first scenario, "Pre-commit validation", describes exactly that case. The user signals readiness to commit, and the agent runs validation first and surfaces any issues. A second scenario, "Explicit validation request", handles the user who asks outright for the code to be validated. Both appear as prose bullets in the agent body:

```markdown
## When to invoke

- **Pre-commit validation.** The user signals readiness to commit. Run validation first and surface any issues.
- **Explicit validation request.** The user asks for the code to be validated.
```